**Troubleshooting: finding the right nonprofit resource on Claude Academy**

**Problem: I don't know whether Claude Academy has anything for nonprofits.**
It does. The "Claude for nonprofits" collection holds courses, guides and workflows written for nonprofit staff and for admins. Topics run from grant research and donor outreach to impact reports, volunteer programs and setting Claude up for an organization.

**Problem: I know my area of work but not which resource fits it.**
Look under "Work smarter with Claude," which is divided by function. The five groups are fundraising and development; programs and volunteers; measurement and evaluation; finance, strategy, and governance; and communications and marketing.

**Problem: I want Claude to work with the tools my organization uses.**
The collection has a heading for this, "Connect your nonprofit tools."

**Problem: I am responsible for setup, not day-to-day use.**
Go to "For admins: set up your organization," and choose by topic:

- For data handling and policy, take the tutorial "Claude for Nonprofits: Data handling and your AI use policy" (25 min).
- To produce a policy, use "Generate an AI policy" (15 min), which is a use case rather than a tutorial.
- For administration, there are two 20-minute tutorials, "Claude Enterprise Administrator Guide" and "Claude Cowork Enterprise Admin Guide."
- For extending workflows, take the tutorial "Scaling workflows with Claude at your organization" (15 min).